**Q: Didn't Spellbook's CEO say that AI has made this a bad time to be a lawyer?**

A: No, he said the reverse. Scott Stevenson, CEO and co-founder of the legal AI company Spellbook, said in Anthropic's customer case study, "I think it's the best time ever to be a lawyer." He based the view on people he knows. "A lot of my lawyer friends were really not that happy with their jobs before AI," he said. "They would spend 10 hours a day copying and pasting documents. Now they're like, 'I actually love my job.'" The remark is Stevenson's own opinion, drawn from his friends' experience. His company's product uses Claude-powered agents to draft and review contracts inside Microsoft Word.